**My Java agent declares an MCP server. How does it get a token?**

The token does not go on the agent. In Claude Managed Agents, reached through `client.beta()` in the Anthropic Java SDK, the agent only names the server and gives its address:

```java
.addMcpServer(BetaManagedAgentsUrlMcpServerParams.builder()
    .name("github")
    .url("https://api.githubcopilot.com/mcp/")
    .build())
```

Credentials for that URL are stored in a vault, a container for MCP server credentials. When the session is created, the vault is attached to it by calling `.addVaultId(vault.id())` on the `SessionCreateParams` builder.